Picture a Claude Managed Agents (beta) research agent that looks things up on a handful of known documentation sites and does nothing else online. Opening the whole internet to it is unnecessary. Under `limited` networking, the sites are entered in the environment's `allowed_hosts`, which governs the `web_search` and `web_fetch` tools too, with the caveat that sandbox code also gains access to each listed host. To have searches run against those sites, the developer repeats them in `web_search`'s `allowed_domains`.